**The `expected_behavior` field in an example Skill evaluation**

In Anthropic's example of a data-driven evaluation for an Agent Skill (instructions that Claude loads when relevant), `expected_behavior` lists the outcomes to check and serves as a simple testing rubric. It is one of four fields in the JSON object. The others are `skills`, which names the Skill under test, `query`, which holds the request, and `files`, which lists the test inputs.

```json
{
  "skills": ["pdf-processing"],
  "query": "Extract all text from this PDF file and save it to output.txt",
  "files": ["test-files/document.pdf"],
  "expected_behavior": [
    "Successfully reads the PDF file using an appropriate PDF processing library or command-line tool",
    "Extracts text content from all pages in the document without missing any pages",
    "Saves the extracted text to a file named output.txt in a clear, readable format"
  ]
}
```